The enforce-voice command in Tribe AI's Brand Voice plugin for Claude Cowork opens with an instruction marked "MANDATORY FIRST STEP". Before it loads any guidelines or processes the content request, Claude is told to check whether the user has a working folder selected for the session. If no folder is selected, the command has Claude stop, warn the user, and wait for the user to confirm before continuing with any enforcement work.